`ZOOM_CLIENT_ID`, `ZOOM_CLIENT_SECRET`, `ZOOM_BOT_JID` and `ZOOM_ACCOUNT_ID` are the four credentials listed in the Team Chat get-started guide of the Zoom plugin, in Anthropic's knowledge-work-plugins repository. All of them are gathered from the config of the app created in Zoom Marketplace. The first two carry no type label. `ZOOM_BOT_JID` is marked for the bot type, meaning an integration on the Chatbot API, and `ZOOM_ACCOUNT_ID` is marked for bot-type use cases.